# From reading to acting: a checklist for the Claude monthly recap

Claude's monthly recap reports on your usage and includes several places to act on what you read. It is available with memory on for Free, Pro, Max, and Ultra plans, not Team or Enterprise, and is rolling out gradually.

- **Look at your timing.** "Your time with Claude" gives your most active day, your peak hour, and your total conversations. The daily activity chart underneath shows how those conversations were distributed over the period.

- **Set limits if you want them.** Suppose your peak hour is later than you would like. Quiet hours and breaks are configured in **Settings > Wellbeing**. With the older Settings layout, click "Set quiet hours and breaks" under the chart. A shortcut to quiet hours and break reminders, "Decide when Claude is off," is part of the recap on iOS and Android and in the older Settings layout on the web.

- **Read the habits and suggestions.** In "Expanding your skills," check-marked notes under "Where you're working well with Claude" describe habits that serve you. Under "2 things to try" (or "One thing to try"), one or two cards each offer a suggestion and a button, for instance "Connect this tool" or "Copy a prompt." A recap may lack either list.

- **Pick a question.** On iOS and Android, "A moment to reflect" presents three questions. Selecting one starts a new chat with that question.

- **Enter a goal.** Pro, Max, and Ultra subscribers can type a goal under "Goals," after which Claude sets up a scheduled check-in on it with them. This is not part of the Free plan.